**If our customer-managed key breaks, the Compliance API marks the session content `not_captured`, right? I planned to alert on that.**

No, and that alert would never fire for a key problem. The Compliance API never reports an unusable key as `not_captured`. The messages endpoint for local sessions (those run on users' machines) instead returns a 503 `overloaded_error` with "Captured content is temporarily unavailable. Try again shortly."

That wording is also what you get for an ordinary transient failure, so a single response can't tell you which cause applies. Recurrence is your only clue: when the error keeps coming back for one organization that uses customer-managed encryption keys, the key is the suspect. Base the alert on repeated occurrences per organization.